**Questions and Answers: Who Gains from Pacific Community Ventures' Use of Claude?**

*What kind of organization is Pacific Community Ventures?*
Pacific Community Ventures (PCV) is a mission-driven community lender, listed in its Claude customer case study as a small organization in North America. CEO and President Bulbul Gupta calls it “a nonprofit responsible small business lender.” It supports owners shut out of capital or quality mentorship at traditional banks, and its aim is good jobs in the communities it serves.

*What do business owners receive?*
They receive anonymized feedback from their workers, gathered through PCV's AIKKA voice survey tool and synthesized with Claude. The purpose is to strengthen retention and job satisfaction. According to the case study, this practice is often out of reach for small business owners, most of whom, among PCV's clients, lack the HR teams that larger companies rely on. Chief Data Officer Sachi Shenoy said sharing the feedback “has been game-changing for them.”

*Can workers respond in their own language?*
Respondents speak in their native language. The technology behind AIKKA supports a broad range of languages, though the four in which PCV's testing has confirmed accuracy are English, Spanish, Hindi and Punjabi.

*What might loan applicants gain?*
The benefits here were hopes rather than results, because PCV's Claude underwriting co-pilot was still in early development. Gupta said PCV wants it to speed up approvals, give underwriters more time to build trust and do outreach, get “more maybe’s to yes,” and move affordable capital into communities faster.

*Why does PCV think this matters competitively?*
Gupta sees it as a rare advantage that the field needs in order to compete with much larger venture-backed fintechs, which Gupta says offer higher rates.